`ANTHROPIC_API_KEY` and `ANTHROPIC_AUTH_TOKEN` hold the two kinds of credential that Anthropic's Admin API (organization management) accepts. The first carries an API key and the second an `org:admin` OAuth token. The default Anthropic SDK client and the `ant` CLI read both variables automatically. With both set, they authenticate with the API key. A shell meant to use the bearer token therefore needs the key variable removed:

```bash
unset ANTHROPIC_API_KEY
```